A support ticket might have no priority yet, so the field in a Claude structured outputs schema must permit null. Because it uses `enum`, the null option goes in its own `anyOf` branch:

```json
{
  "anyOf": [
    { "enum": ["low", "high"] },
    { "type": "null" }
  ]
}
```

Schemas with `const` or `allOf` take the same wrapper. A simple field needs only a type list such as `"type": ["string", "null"]`. Both forms replace OpenAPI's `nullable`, which the Claude API rejects with a 400 error. Claude 5.5 and earlier models differ on some rules.